Nine tools were named as usable directly inside Claude on January 26, 2026. They covered analytics charts and data questions (Amplitude and Hex), projects and tasks (Asana and monday.com), files (Box), presentations (Canva), company and contact research (Clay), diagrams (Figma) and messaging (Slack, from Salesforce). Anthropic published this list when it announced interactive connectors, the in-conversation tools powered by MCP Apps.